The `state` parameter gets its own guardrail in the OAuth 5-Minute Preflight Runbook of the partner-built Zoom plugin for Claude. For Zoom user OAuth flows, the runbook says to always generate `state` and verify it, to expire it quickly and to consume it only once. When a callback carries a `code` but the state is missing or invalid, the callback should be rejected and auth restarted.